**Worked example: a coordinator with one helper and itself**

Suppose a team uses the Anthropic Terraform provider and has already defined an `anthropic_beta_bedrock_agent` resource named `researcher`, a Managed Agents agent on Amazon Bedrock. The team wants a second agent to act as coordinator, able to spawn `researcher` or another copy of itself. This goes in the second agent's `multiagent` block:

```terraform
multiagent = {
  coordinator = {
    agents = [
      {
        agent = {
          id      = anthropic_beta_bedrock_agent.researcher.id
          version = anthropic_beta_bedrock_agent.researcher.version
        }
      },
      { self = {} }
    ]
  }
}
```

`multiagent` requires `coordinator`, and the optional `agents` list holds 1–20 agents that the coordinator may spawn as session threads. An entry can be an agent ID string, a versioned `{"type":"agent","id","version"}` reference, or `{"type":"self"}`, which allows recursive self-invocation. In the Terraform schema, an entry uses either `agent`, with optional `id` and `version`, or an empty `self`.

The first entry sets `version` to the referenced agent's own `version`, which makes it follow new versions. Without `version`, the entry would stay at the version that was latest when the agent was added, moving to the latest when `id` or the entry's position in a list changes. Removing `version` later keeps the current version. A specified value must be at least 1.

For the list to be valid, `researcher` must exist, must not be archived, and must not have `multiagent` set, because the depth limit is 1. Entries must reference distinct agents once `self` and string forms are resolved, only one `self` is allowed, and no two entries can name agents with the same name in any letter case.

If someone replaces the `self` entry with another agent outside Terraform, the plan does not show the change.